Directories go stale and businesses close, and a lead list carrying dead companies is abandoned after the third bounce. To prevent that, each company is checked before it is added: its website must resolve and the business must look active, confirming that it still exists and still fits. This check is an instruction to Claude in lead-finder, part of Anthropic's Small Business plugin, which describes it as quick and as the difference between a list that gets worked and one that gets deleted.